**Q: I've written a few plugin skills, and my understanding is that SKILL.md should stay somewhere under two thousand words, with the description in third person. Does that match plugin-dev's guidance?**

Yes. The workflow in plugin-dev's skill-development skill for Claude Code asks for a lean SKILL.md body of 1,500-2,000 words in imperative form, as in "Validate the input before processing." The YAML frontmatter at the top of the file should carry a third-person description with trigger phrases, meaning specific things a user would say:

```yaml
description: This skill should be used when the user asks to "create a hook", "add a PreToolUse hook", "validate tool use", or mentions hook events. Provides comprehensive hooks API guidance.
```

SKILL.md should also reference its supporting files. The contents of `references/`, `examples/` and `scripts/` are added in the following step, as needed.